**Review and verification requirement for Claude vision**

Review and verification are expected for every image interpretation from Claude vision, whether it comes from Claude Opus 5.6 or another Claude model, and they matter most in high-stakes use cases. Two categories of work go further and call for human oversight: tasks requiring perfect precision and sensitive image analysis. Claude should not be used for either category without a person supervising.